A help desk analyst named Rosa gets a ticket from a sales director: the Claude app on his work iPhone seems to be missing newer features, and he wants to know why he should not just fetch the latest version himself. The company is on an Enterprise plan and installed the app on staff phones through Intune.

The app on his phone is Claude for Intune, the managed version of Claude for iOS for Enterprise plans. Because the organization installed it through Intune, the IT team controls when it updates. Rosa replies that the timing is in her department's hands, so his request belongs with them. The manual route of opening the App Store, tapping "My Account", scrolling to pending updates, and tapping "Update" is how someone updates Claude for iOS outside that arrangement.